**Q: I'm building a proxy that merges tools from several MCP servers, and two of them both have a `search` tool. Is one server breaking the spec? I figured I'd prefix each tool with the server's name from `serverInfo`.**

Neither server is at fault. Under the Model Context Protocol (MCP) specification version 2026-07-28, tool names SHOULD be unique within a server, and that uniqueness is scoped to a single server. Clients or proxies aggregating several servers MAY run into collisions like yours and SHOULD implement a disambiguation strategy, such as prefixing tool names with a server identifier.

Prefixing is fine, but pick another identifier. The server `name` in `serverInfo` is not guaranteed to be unique across servers and SHOULD NOT be relied on for disambiguation.